`/ramp` and `/semester-handoff` cover the two ends of a semester in Anthropic's Claude for Law School Clinics plugin. Students use `/ramp` for onboarding, which includes clinic procedures, a tool walkthrough and practice exercises; it doesn't replace the professor's orientation. `/semester-handoff` handles offboarding by producing per-case handoff memos for the next cohort. It doesn't close cases. A case that closes at semester end gets a final `/status internal` memo and is marked closed in the handoff document.